# Worked example: restoring the default key on a Google Cloud Storage bucket

A team using Enterprise Frontier Safeguards (beta) on Claude Platform has customer-owned storage, a bucket of its own, in Google Cloud Storage. The bucket was built from Anthropic's setup file and activated. Later, an engineer pointed its default key at a different key, and some objects were written under that key.

**The failure.** The team sends an Admin API request to attach the bucket to a workspace and gets a 400 error. In the body, `error.details.error_code` reads `storage_verification_failed`, and `error.details.failed_checks` lists an `encryption` check.

**The cause.** The setup file sets the bucket's default key, and that key should have been left alone. On each attach, Anthropic confirms that the default key still matches the one in place at activation. Here it no longer matched.

**The repair.**

1. The engineer returns to the folder used for the original apply and applies again with unchanged values.
2. They read the plan and confirm that it destroys nothing.
3. They send the attach request once more.

**What stays behind.** Setting the default back doesn't change existing objects. Those written under the other key remain encrypted with it, so the team leaves that key enabled.

**If the repair hadn't worked.** Suppose the key couldn't be set back, or the team preferred another key. The next step would be contacting the Anthropic account team, and doing so before registering a newly named bucket and applying a new setup file from a new empty folder.